A team that reaches Claude Fable 5.2 through Claude in Microsoft Foundry and wants fast mode should first confirm that its deployment is hosted on Anthropic, since fast mode on Foundry is offered for those deployments. The other three places where Messages API requests can use fast mode with this model are the Claude API and the two Claude Models on Google Cloud offerings, Google managed and Anthropic managed. On Foundry, the dedicated model ID to use is `claude-fable-5-2-fast`.